**Conditions for turning on domain claiming in Claude Enterprise**

Domain claiming, which sends everyone who signs in with a company's email domain into its Claude Enterprise organization, requires four conditions before it is turned on:

- The domain is verified, which proves the company owns it.
- Organization creation on the domain is restricted.
- Single sign-on is enforced, not just configured.
- Provisioning, either JIT or SCIM, is live.

Together these give each person on the domain a way to sign in after their account moves into the organization.